Claude Tag spend reporting in claude.ai is organized by channel, not by user. Claude Tag lets Slack users work with Claude in channels, and that channel work bills to the organization's usage balance. It isn't charged to the seat of the person who made the request, or to any other user's seat. The figures that claude.ai displays therefore tell an admin what each channel spent and don't list an amount for each person who asked Claude for something.